Configuring a fallback for Claude Haiku 5.5 traffic? A target such as Claude Fable 5.1 or Claude Opus 5 will respond successfully but without the reasoning Claude Haiku 5.5 built up, since its `thinking` blocks are dropped for that Claude API request as `model_binding_mismatch`. Keeping the reasoning requires one of exactly six models: Claude Sonnet 5.5, Claude Sonnet 5.6, Claude Opus 5.5, Claude Opus 5.6, Claude Mythos 5.2 or Claude Fable 5.2.